# Worked example: renaming a function with Glob, Grep and Edit

Suppose an agent built with the TypeScript Agent SDK is asked to rename `fetchUser` to `loadUser`. Three built-in tools cover the job, and the JSON below shows inputs that match each tool's type.

**Step 1: list candidate files.** `Glob` does fast file pattern matching and works with a codebase of any size. `GlobInput` requires the `pattern` string, and the `path` string is optional.

```json
{ "pattern": "**/*.ts", "path": "src" }
```

**Step 2: find the name.** `Grep` is built on ripgrep and supports regular expressions. As with `Glob`, `pattern` is the only required field.

```json
{ "pattern": "fetchUser", "path": "src", "output_mode": "files_with_matches" }
```

The `output_mode` field of `GrepInput` takes `"content"`, `"files_with_matches"` or `"count"`. The other optional fields are the strings `path`, `glob` and `type`; the booleans `"-i"`, `"-o"`, `"-n"` and `multiline`; and the numbers `"-B"`, `"-A"`, `"-C"`, `context`, `head_limit` and `offset`. To print only the matched parts of each line, Claude sets `"-o"`, which requires `output_mode: "content"`:

```json
{ "pattern": "fetchUser\\w*", "output_mode": "content", "-o": true }
```

**Step 3: make the change.** `Edit` replaces exact strings, so the regular expression from step 2 has no place in `old_string`. `FileEditInput` requires `file_path`, `old_string` and `new_string`, and it accepts an optional boolean, `replace_all`.

```json
{
  "file_path": "src/users.ts",
  "old_string": "fetchUser",
  "new_string": "loadUser",
  "replace_all": true
}
```